BigCommerce Sales & CRO - Automations.app, a Claude marketplace plugin that audits BigCommerce store URLs for lost sales, also supports planning and measurement. It can be used to plan three kinds of automation: welcome, abandoned cart, and win-back. It can also be used to measure incremental orders and profit. CRO, in the plugin's name, is short for conversion rate optimization.